**Ran the pdf skill's structure extraction on a scanned form and every piece of text came back like "(cid:X)". What now?**

That result is the cue for Approach B, Visual Estimation. The pdf skill's FORMS.md in the anthropics/skills repository describes Approach B as the fallback for scanned or image-based PDFs where structure extraction (`extract_form_structure.py`) found no usable text labels, and it gives all text showing as "(cid:X)" patterns as an example of that situation. The preferred method, Approach A (Structure-Based Coordinates), is for cases where the script found text labels in the PDF. Under Approach B, Claude instead converts the PDF to page images, estimates where the fields are, and refines those positions with zoomed crops.